**I deployed Claude in Microsoft Foundry as Hosted on Azure, but now I need the Files API, which requires Hosted on Anthropic. How do I switch?**

Moving between the two hosting options is done with a new deployment. The hosting option determines whether the Anthropic-operated service runs inference on Azure infrastructure or on Anthropic infrastructure. The steps are the same in either direction:

1. Create a new deployment of the model's other hosting version, which in your case is Hosted on Anthropic.
2. Change your application so the `model` parameter carries the new deployment name.
3. Once traffic has moved, delete the old deployment.

Check model availability when going the opposite way, since some models, such as Claude Opus 5.6, are offered only as Hosted on Anthropic.